**Q: Do the Claude for Legal plugins share any commands, or do I have to learn each one from scratch?**

Two commands recur across the ip-legal, litigation-legal, privacy-legal and product-legal plugins in Anthropic's Claude for Legal repository. Each has `cold-start-interview`, which learns the practice, and `matter-workspace`, which manages matter workspaces at the practice level.

Commands take the form `/<plugin>:<command>`, so the plugin name comes first:

```
/privacy-legal:matter-workspace
/ip-legal:cold-start-interview
```

The interview differs by plugin. The ip-legal version learns your IP practice and posture, litigation-legal covers risk, landscape and house brief style, privacy-legal learns your privacy practice, and product-legal connects the launch tracker and learns calibration.